Client-readable advisor output is unavailable to Claude Managed Agents (beta) agents running on Claude Opus 5 and later, Claude Sonnet 5.5 and later, Claude Fable 5.2, Claude Mythos 5.2, Claude Fable 5.1, or Claude Mythos 5.1. Those models accept only redacted advisors, which the agent reads server-side and the client cannot. Reading the advice requires an agent model of `claude-opus-4-8` or below, paired with a plaintext advisor such as `claude-opus-4-8`.